Sofia juggles six client projects on one laptop. She has been pasting "please check this for vulnerabilities" at the end of every request to Claude Code, and she forgets about half the time. She wants a check that is there in every project without asking.

The security-guidance plugin, from the official Anthropic marketplace, has Claude review its own changes automatically. To install it, she runs `claude` in her terminal and pastes this at the Claude Code prompt:

```text
/plugin install security-guidance@claude-plugins-official
```

A panel opens, and she selects **Install for you (user scope)**. User scope makes the plugin load in every new local session she starts on that machine. The install is complete when `Plugin is now active.` appears. These steps are for the terminal; the desktop app, the VS Code extension and cloud sessions work differently.